**Q: How long will `ant` wait for stdin? My template renderer is slow to start, and I assumed the CLI blocks until the pipe closes.**

It doesn't block. Anthropic's `ant` CLI looks at stdin a single time and waits 10 ms at most. If your renderer has produced nothing by then, `ant` doesn't read stdin at all. That holds for a pipe (`cmd | ant ...`) and for process substitution (`ant ... < <(cmd)`).

What follows depends on the request. With a required field absent, `ant` usually stops with a `Required flag` error. When nothing required is missing, it sends the request without the body and prints no warning.

Let the renderer finish first, then supply the result through a `< file` redirect, a heredoc or a here-string, so the body is ready at startup.